A site reliability engineer named Dong-hyun is puzzled. His Claude Code sessions fail at start with `Argument list too long`, yet `getconf ARG_MAX` reports about 2 MB on the Linux host, and his script's command line is far smaller than that.

He is checking the wrong limit. His script is a wrapper that the runner launches in place of the Claude Code binary in a self-hosted environment, a public beta feature on Team and Enterprise plans. The wrapper packs the control plane's prompt and his own text into a single `--append-system-prompt` argument. Linux caps each single argument at 32 memory pages, which is 128 KB with the usual 4 KB pages. The `getconf ARG_MAX` figure, often 2 MB, is a separate limit covering all arguments and the environment together. A command can therefore stay well under that total and still fail because one argument reached 128 KB.